**Do MCP and built-in tools in Claude Managed Agents need a different approval event than my custom tools?**

No, one event type covers all three. Whenever a call's state is `ask`, meaning it is waiting for approval, Anthropic's TypeScript reference loop prompts the user and sends a `user.tool_confirmation`. The `tool_use_id` field takes the ID of the tool-call event, and `result` is `"allow"` or `"deny"`.

```typescript
await client.beta.sessions.events.send(session.id, {
  events: [
    {
      type: "user.tool_confirmation",
      tool_use_id: call.id,
      result: approved ? "allow" : "deny"
    }
  ]
});
```

`call` may be an `agent.custom_tool_use`, `agent.tool_use` or `agent.mcp_tool_use` event, and `approved` is your user's answer. Permission policies on custom tools require `@anthropic-ai/sdk` 1.19.0 or later.